When a hotel guest changes language mid-chat, a concierge app on Claude Opus 5.5 swaps in translated instructions and resends the whole history. The developer wants to know whether this habit survives a move to Claude Fable 5.2.

It doesn't. Every request to Claude Fable 5.2 gets a prefix check, which fails when `system`, `tools` or earlier messages change mid-conversation and thinking blocks (the model's earlier reasoning) are then sent back. A failed check produces a 400 error.

Code coming from Claude Opus 5.5 should be tested before the switch. One test on Claude Fable 5.2 is to run a session with the `thinking-binding-controls-2026-08-01` beta header and `prefix_mismatch_behavior: "drop_block"`, log `input_transformations`, and fix each `prefix_binding_mismatch` entry.

An app that already passes the check on Claude Opus 5.6 can skip retesting, since Claude Fable 5.2 looks for the same edits.